**Q: I'm building an app that needs to know about a Zoom meeting and then react when things happen in it. Does the Zoom plugin for Claude have a worked pattern for that?**

Yes. The partner-built Zoom plugin in Anthropic's `anthropics/knowledge-work-plugins` GitHub repository has a use-case guide called "Meeting Details with Event Subscription". Inside the plugin it lives at `skills/general/use-cases/meeting-details-with-events.md`.

The guide describes what it calls a common integration pattern, in two parts. Your app first gets the meeting's information through the Zoom REST API. It then receives real-time updates through webhooks, which are notifications that Zoom sends to an endpoint you run. Those updates arrive when the meeting starts, when it ends, and when participants join or leave.